**Claude spins up way too many agents when it builds a dynamic workflow in Claude Code. Can I hard-limit the count?**

You can steer the size, but the setting for it is not a hard limit. Claude Code 2.1.202, released July 6, 2026, added a "Dynamic workflow size" option in `/config`. It controls how large Claude generally makes dynamic workflows, with small, medium and large agent counts as the choices. Run `/config`, find "Dynamic workflow size" and choose small if you want leaner runs.

Treat it as a preference. The option was introduced as an advisory guideline, not an enforced cap, so choosing small does not guarantee a maximum number of agents. Run `claude --version` to confirm that you are on 2.1.202 or later.